**I'm setting up a custom connector in Claude. What are the sign-in choices, and why did the OAuth client option disappear on me?**

A custom connector (a remote MCP server you add to Claude) has two related settings. Authentication sets how people connect to the server, with three choices: "Sign in now," "Sign in when needed," and "No sign in."

OAuth client sets how Claude identifies itself to the server's authorization server. It also has three choices: "Use Claude's published identity (Recommended)," "Register automatically," and "Use your own OAuth client."

The OAuth client setting isn't shown when "No sign in" is selected under Authentication, which is the likely reason it vanished. If your server does need people to sign in, choose one of the other two Authentication options.